**Q: On Windows, our Claude Desktop on 3P settings live in machine policy. I put the plugin marketplace list in user policy, and nothing shows up. Aren't the two merged?**

No. When machine policy is present, Claude Desktop ignores user policy, so it doesn't use a marketplace list placed there. Move `allowedPluginMarketplaces`, the setting that lists your organization's plugin marketplaces, into the same registry hive as the rest of your configuration, which in your case is the machine one.

Check the value's format while you move it. `allowedPluginMarketplaces` is a JSON array, but the Windows registry needs that array encoded as a string, and so does a macOS profile. If you fill in an entry under **Plugins** in the in-app configuration window, the form exports the encoded JSON for you.